A practice manager opens a newly created client file and wonders where the line at the very top, above the title, comes from. The file is `matter.md`, which the matter-workspace skill of the commercial-legal plugin (GitHub repository anthropics/claude-for-legal) writes for each matter. Its template opens with this placeholder:

```markdown
[WORK-PRODUCT HEADER — per plugin config ## Outputs — differs by role; see `## Who's using this` in the practice-level CLAUDE.md]
```

The template does not fix the header's wording. The work-product header is taken from the `## Outputs` section of the plugin config, and it varies with the user's role. To see which role applies, the manager looks under `## Who's using this` in the practice-level CLAUDE.md, the plugin's practice profile. The title line, `# Matter: [Client] — [short description]`, follows the header.